Priya runs a small regional bakery chain and is drafting next year's plan. She notices that every scenario she has written is a variation on the same three ideas, and she wonders whether a tool exists that would raise questions she never thought to ask.

One candidate is What If Explorer, a plugin listed in the Claude plugin marketplace. Lumin makes it, and the listing marks it as "Anthropic verified." The listing describes its purpose in one line: "Discover possibilities you haven't considered: what-if questions and niche assumptions grounded in real-world events."

That description matches Priya's problem, since the options she has overlooked are the ones missing from her draft. By Lumin's listing, the plugin works through what-if questions and niche assumptions, and real-world events are their basis. She can find What If Explorer at https://claude.com/marketplace/plugins/what-if-explorer.